Web fetch, Claude's tool for retrieving webpages and PDF documents, has the status Eligible for zero data retention (ZDR), with two qualifications. First, restrictions apply to Covered Models. Second, `web_fetch_20260209` and later versions are not eligible by default for two forms of ZDR, Legacy ZDR and EFS ZDR. The cause is dynamic filtering, the feature in which Claude writes and runs code to filter fetched content before it enters the context window.